**Q: I've been told you must add a batch tool wrapper or Claude will never call tools in parallel. Still true?**

That belief is mistaken. Parallel tool use is on by default in the Claude API unless you set `disable_parallel_tool_use`, so Claude can already return several tool calls in one assistant turn. The batch tool, a meta-tool that wraps several invocations of your other tools, is an optional pattern from the Claude Cookbook recipe published March 5, 2025. If Claude already returns all the calls you need in one turn, you don't need it.

The recipe's own recorded run shows such a case: `claude-sonnet-5-5` called `get_weather` and `get_time` together before any batch tool was added. Consider the pattern when you see Claude calling tools one at a time on your prompts, since each sequential call costs an extra round trip.